`required_providers`, inside the `terraform` block, is where a basic setup of the Anthropic Terraform provider (beta) begins. It names the source and version. A string variable then carries the organization ID, which the Claude API requires, into the provider block.

```hcl
terraform {
  required_providers {
    anthropic = {
      source  = "anthropics/anthropic"
      version = "~> 0.3.0"
    }
  }
}

variable "organization_id" {
  type = string
}

provider "anthropic" {
  organization_id = var.organization_id
}
```

Swap `0.3.0` for the newest minor version that the Terraform Registry lists.